**What are the ways old work can replay after an unpause on self-hosted Claude Managed Agents, and how do I block them?**

There are three:

* After the next message, an interrupted call can run again in a sandbox with the same `/workspace`.
* If the session's last model call failed or came back empty, the next message can make the server repeat it, so the agent can call tools before reading that message.
* A late or repeated tool result can restart a failed model call.

Archiving the session prevents these repeats, though it's irreversible and the session can lose `/workspace`. If you keep the session, hold back your applications and your own workers until you have ended the unfinished turns. Start them again after the last session is done.